A customer phones a wedding photographer, annoyed that her message from last week went unanswered. The contact form on his WordPress site told her it had been submitted, yet he never saw an email or a new entry in his customer database. He has no idea where the message vanished.

This is the case that `wordpress-missing-leads-troubleshooter` diagnoses: a WordPress contact form that says it submitted while leads or notifications are missing. The skill is included in WordPress Lead Generation & CRO - Automations.app, a plugin listed in the Claude marketplace.

Its method, as described in the listing, is to use redacted evidence to separate three kinds of failure: acceptance, notification email and CRM routing. For the photographer, that means sorting out whether the trouble lies in the submission being accepted, in the alert email or in the routing to his CRM.